Picture a research assistant that searches, reads and summarizes over dozens of turns on the Claude API. Its requests have two parts: fixed instructions shared by every session, and a conversation history that gets longer with each step. The developer wants both parts to be billed cheaply on repeat sends and wonders whether to choose hand-placed markers or the automatic option.

For agent loops, the robust prompt caching shape uses both. One explicit breakpoint, a `cache_control` marker placed by the developer, goes on the static prefix. Top-level automatic caching then handles the tail, meaning the growing conversation after that prefix. The split matters because automatic caching only amortizes within one conversation, so the explicit breakpoint is what serves the instructions shared across separate research sessions, while automatic caching follows the history inside each session.